Answering tool calls side by side, and trying a send again after it fails, are two abilities that a Python client for Claude Managed Agents gets from an asynchronous design. In that design, the developer's code for running a tool and for asking the user is declared with `async def`, under the names `call_tool` and `approved_by_user`. The pattern that awaits both functions is the reference custom tool loop, which needs Python 3.11 or later and `anthropic` 2.19.0 or later.

```python
async def call_tool(name, input): ...
async def approved_by_user(name, input): ...
```